**Questions and answers about the Hebbia MCP server for Claude**

*Which tools come with the Hebbia MCP server?*

There are six. In the order that Hebbia's Claude marketplace listing gives them, they are:

1. `list_organizations`
2. `list_projects`
3. `list_sources`
4. `ask_project`
5. `ask_sources`
6. `ping`

*What kind of work is it meant for?*

Finance work. According to the listing, the Hebbia MCP (Model Context Protocol) server supports financial workflows across a range that starts at research and reaches the building of three kinds of output: reports, slides and financial models.

*Whose knowledge does it draw on?*

The listing points to the user's own firm, saying that the server "lets you tap into your firm's knowledge". It describes the overall effect as bringing Hebbia's institutional intelligence into Claude.

*Which decisions is that knowledge supposed to improve?*

Two subjects are named, deals and investments. The claim that users can make better decisions about them comes from the marketplace listing.

*Where can Hebbia be found, and how does it present itself?*

Hebbia appears in the Claude marketplace on claude.com under the tagline "AI for financial rigor". An "Add to Claude" link on that page opens in a new tab.

*How can the six names be remembered?*

Count them as three, two and one. Three start with `list_` and end in organizations, projects and sources. Two start with `ask_` and end in project and sources. The remaining one is `ping`.